For data handling, the text editor tool on the `/v1/messages` endpoint is eligible for zero data retention, with the exception that restrictions apply to the models designated Covered Models. The tool lets Claude view, create and edit text files. It is a client-side tool, which means that it runs in the developer's own environment: the developer's application handles commands such as `view` and `str_replace` and returns the outcome to Claude.